An events designer wants a branded backdrop for a company's Zoom meetings, with a gradient, a title and several decorative shapes. Her developer's first draft sends each piece to Zoom as a separate picture, and he asks whether that is the right approach.

The performance tips in the Zoom plugin (in anthropics/knowledge-work-plugins) for Layers API immersive mode, where an app replaces the gallery with its own layout, advise otherwise. They recommend minimizing `drawImage` calls by batching updates, and pre-rendering complex backgrounds to a canvas. The developer can paint everything onto one canvas and send the result once:

```javascript
const canvas = document.createElement('canvas');
canvas.width = 1280;
canvas.height = 720;
const ctx = canvas.getContext('2d');
// ... draw on canvas ...
const imageData = ctx.getImageData(0, 0, 1280, 720);
await zoomSdk.drawImage({ imageData, x: 0, y: 0, zIndex: 0 });
```

`drawImage` takes a JavaScript `ImageData` object, not base64.